**Claude Science desktop app: differences on Windows**

The Claude Science desktop app on Windows has Claude run shell commands with PowerShell. The **Model endpoints** section of **Settings** > **Compute** (NVIDIA BioNeMo NIM) isn't available there. Custom connectors that run a local command start with `npx`, `node`, `python`, or the full path of a program. Connectors launched through `npm` or through a `.cmd`, `.bat`, or `.ps1` file aren't supported. The app has closed, with access ending on December 16, 2026 (January 8, 2027 for Enterprise), and Claude Science is now in Claude.